Accountants using a month-end closing tool see a bar creep from 30 to 35 and have no idea what the system is doing. The tool talks to a Model Context Protocol (MCP) server, and its developer has been filling the text part of each update with internal stage codes such as `S3_B7`.

MCP progress notifications, the `notifications/progress` messages a server sends during a long request, have an optional `message` field for this purpose. According to specification version 2026-07-28, it SHOULD provide relevant human-readable progress information. A sentence about the current step meets that recommendation, and an internal code does not:

```json
{
  "jsonrpc": "2.0",
  "method": "notifications/progress",
  "params": {
    "progressToken": "abc123",
    "progress": 35,
    "total": 100,
    "message": "Matching invoices to payments"
  }
}
```

The server may also leave `message` out, since the field is optional.